**Decision guide: checking the offline Claude Desktop `.deb` again on the device**

You have downloaded the offline package of Claude Desktop on third-party (3P), verified it on a connected computer, and are about to copy it to Linux devices. These questions decide what else to check.

**Is the device supported?** The offline `.deb` runs on Ubuntu 22.04 or later, on x64 or Arm. It doesn't support Debian, and Anthropic provides no RPM package.

**Can other people change the file before it reaches the device?** If they can, check the file again on the device. The method depends on the Ubuntu version.

**Ubuntu 24.04 or later.** Copy the signature file (`claude-desktop-offline.deb.asc`) and Anthropic's signing key (`key.asc`) along with the package, and repeat both checks:

```bash
gpg --import key.asc
gpg --assert-signer 31DDDE24DDFAB679F42D7BD2BAA929FF1A7ECACE \
  --verify claude-desktop-offline.deb.asc claude-desktop-offline.deb
dpkg-deb -f claude-desktop-offline.deb Version Architecture
```

The `gpg` check passes only if it prints both `Good signature from "Anthropic Claude Code Release Signing <security@anthropic.com>"` and `asserted signer '31DDDE24DDFAB679F42D7BD2BAA929FF1A7ECACE'`. Disregard the warning about the key not being certified with a trusted signature, but halt if `gpg` calls the key revoked or expired. The `dpkg-deb` command covers what a signature can't show, namely which package the file is. Expect your intended version with a `+offline` ending, and `amd64` on x64 hardware or `arm64` on Arm hardware.

**Ubuntu 22.04.** Its `gpg` is too old for that check, so compare hashes instead. Run `sha256sum` on the `.deb` on the computer where you checked the signature, run it again on the device, and proceed only when the two results match. Don't send the first result along with the file, because anyone able to alter the file could alter the result too.